**Q: I manage our brand but I'm not a lawyer. If I use the IP Counsel plugin to put together a cease-and-desist letter, is anything handled differently for me?**

One extra document comes your way. Under the cease-desist skill in the ip-legal plugin from Anthropic's claude-for-legal repository, users who are not lawyers get a one-page brief for their conversation with an attorney, and it arrives before the pre-delivery gate clears. That gate is the checkpoint in send mode (`/ip-legal:cease-desist --send`) that runs before any final draft of the letter is written to disk, and the skill tells Claude not to skip it.